**Q: How did Sonnet with an Opus advisor do on BrowseComp and Terminal-Bench?**

Anthropic reported on April 9, 2026 that Sonnet 4.6 with Opus 4.6 as an advisor, a model it consults for guidance while doing the task itself, improved scores on both BrowseComp and Terminal-Bench 2.0. The pairing also cost less per task than Sonnet 4.6 alone. All of these runs had thinking turned off, and Sonnet 4.6 ran at medium effort.

BrowseComp runs used web search and web fetch tools on 1,266 problems with one attempt each, and the Sonnet 4.6 advisor run used Anthropic's suggested system prompt for coding. Terminal-Bench 2.0 runs used bash and file editing tools, averaged five attempts per task across 89 tasks, and did not use that prompt.